Before an MCP tunnel stack in Claude Enterprise reaches Anthropic by way of a forward proxy, check permission in two places. On the proxy, confirm that it allows the stack's connections to Anthropic. Then look at the address that the proxy's traffic leaves from, its egress address, and make sure your organization's IP allowlist includes it. Organizations without an IP allowlist have no entry to add.